# Side by side: Add Project Tag Value and Update Project Tags

The Claude Admin API changes project tag data through two endpoints. Both are in beta under the header `ce-project-tags-2026-10-09`, and both paths follow `https://api.anthropic.com/v1/organizations/apps`. One acts on a tag key's list of values; the other acts on a claude.ai project.

| | Add Project Tag Value | Update Project Tags |
| --- | --- | --- |
| Request | `POST /project_tag_keys/{project_tag_key_id}/values` | `POST /projects/{claude_project_id}/tags` |
| Effect | Adds a value to the key's list | Sets or removes tags |
| Unit per request | One value | One project |
| Activity `type` | `claude_project_tag_key_values_updated` | `claude_project_tags_updated` |

**Shared: the rate limit.** Requests to either endpoint count toward the organization's Admin API rate limit. Because a request covers a single value or a single project, a bulk job has to be planned around that limit.

**Shared: the Activity Feed.** A request that changes something adds one activity, of the type in the table, to the organization's Compliance API Activity Feed. A request that made its change but returned a `503` error might leave no activity behind.

**Shared: exact values.** The API compares values exactly, including case, so `Pilot` and `pilot` differ. Text written in two Unicode forms counts as two values. A script that adds a value with one endpoint and sets it with the other should send the same string to both.

**Particular to Update Project Tags.** Each name in `tags` has to be identical to a tag key's `key`, letter case included. The `claude_project_id` in the path is an opaque string that code sends unchanged.